**Q: Isn't the MCP discovery cache always on in Claude Code? My colleague sees `cached` servers and I never do.**

It was on by default before v2.1.238. Now the discovery cache, which stores a remote HTTP or SSE server's tool list from a previous session, is off by default unless a gradual rollout has enabled it for your account. It needs Claude Code v2.1.221 or later.

Set `MCP_DISCOVERY_CACHE=1` to turn it on, or `MCP_DISCOVERY_CACHE=0` to opt out of the rollout. To exclude a single server, set the `discoveryCache` field to `false` in that server's configuration:

```json
{
  "mcpServers": {
    "example": {
      "type": "http",
      "url": "https://mcp.example.com/mcp",
      "discoveryCache": false
    }
  }
}
```